**Q: The target company I'm looking at renamed its expense lines between years and changed an accounting policy partway through. Does Anthropic's datapack-builder skill deal with that, or does it copy the statements as they are?**

It deals with both. The datapack-builder skill, in the investment-banking plugin of Anthropic's financial-services repository, opens its normalization phase with Step 2.1, "Normalize accounting presentation". The step tells Claude to use consistent line item names across all years and to note any accounting policy changes. It also tells Claude to standardize revenue recognition treatment, to identify and document one-time charges, and to create an "Adjusted EBITDA" reconciliation if one is needed. That reconciliation is conditional, so the skill doesn't call for it in every data pack.